**Detaching our bucket from a workspace with `ant`: any extra flag?**

*Short version: EFS storage, Google Cloud Storage bucket, want to detach it from one workspace. Anything to add to the command?*

Yes, add the beta value:

```
--beta efs-2026-10-01
```

Detaching Enterprise Frontier Safeguards (EFS) customer-owned storage is a workspace request that sets `inference_data_privacy`, and so is attaching it. The `ant` CLI doesn't send the `anthropic-beta` header on those requests, which is why the flag belongs on both the attach and the detach command. EFS is in beta, and `efs-2026-10-01` is its beta value.

Commands on the External Storage, which is Anthropic's record of your bucket, need no such flag, because `ant` sends `anthropic-beta: efs-2026-10-01` on them itself.